An orchard-management startup is sketching two pieces: a grower chat built on direct API calls and a harvest-planning agent built on Managed Agents. Both need old history condensed, and the team wants one platform for the pair.

Compaction, which summarizes older context, is offered in beta through both the Messages API and Managed Agents on the Claude API, Claude Platform on AWS, and Claude Models on Google Cloud (Anthropic managed). Amazon Bedrock and Amazon Bedrock (bedrock-runtime) offer it through the Messages API only, so neither Bedrock listing covers the agent.

On the three platforms with both, the Managed Agents model list equals that platform's Messages API list plus Claude Haiku 4.5. A model picked for the chat, such as Claude Sonnet 5.6, therefore suits the agent too. The chat opts in with a `compact_20260112` edit and the `compact-2026-01-12` header, while Managed Agents compaction is always on.